Marisol sells handmade ceramics online and already uses Claude to draft her product descriptions. She wonders whether the same assistant could also help her run the shop itself, so that she isn't jumping between a chat window and her store.

The Claude marketplace has a listing for this: the Shopify plugin, found at claude.com/marketplace/plugins/shopify. Its one-line summary reads "Build, manage, and analyze your Shopify store." Those three verbs match the listing's longer description, which covers creating a store and adding products, managing inventory and discount codes, and pulling analytics on the store's performance.

To get started, Marisol opens the Shopify listing and selects its "Add to Claude" link, which opens in a new tab.